Two questions test the accuracy of a reply from a Claude-based support agent. Does the reply agree with company policy and established facts? Verifying that is the guardrail known as cross-checking information. Is the reply grounded in the material that the agent was given? Fact-checking mechanisms and citations provide that grounding, and implementing them is how you reduce hallucination.